**Q: We took away a contractor's role on our self-hosted Claude Managed Agents server, though he's still around on another project. Did that end the recurring agent runs he set up?**

No. When a person loses their role or leaves, their scheduled deployments keep starting sessions in their name. To stop the runs permanently, an administrator has to list the scheduled deployments that the person created and archive each one.

Find out whether he also had the server API key. If he did, review the scheduled deployments created with that key too. You list those by using `server` as the subject, the creator identifier that the list is filtered on.